A machine learning engineer at a publishing house already has a homemade system that makes the company's assistant quote its reference books. Her manager asks whether there is any evidence that a built-in option would do better than what the team wrote.

Anthropic gave one figure in its June 23, 2025 announcement of Citations, the API feature that has Claude reference the exact passages it uses from supplied documents. Its internal evaluations showed that Claude's built-in citation capabilities outperformed most custom implementations, increasing recall accuracy by up to 15%. When she reports this, three qualifiers belong with it. The evaluations were Anthropic's own, the comparison held for most custom implementations rather than all, and 15% was an upper figure. The announcement listed the new Claude 3.5 Sonnet and Claude 3.5 Haiku as the models supporting Citations.